**Setting story points and reordering issues via the Jira API: how?**

Both are in the Jira Agile API. Story points are read with `GET` and set with `PUT` on `/rest/agile/1.0/issue/{idOrKey}/estimation`, which takes a `boardId` parameter. The jira-api skill in Anthropic's claude-tag-plugins repository shows the `PUT` body with the value as a string:

```json
{"value":"5"}
```

Reordering is called re-ranking and uses `PUT /rest/agile/1.0/issue/rank`. The body names the issues to move and the issue they should be ranked ahead of, so this example places PROJ-2 before PROJ-1:

```json
{"issues":["PROJ-2"],"rankBeforeIssue":"PROJ-1"}
```